Adding up tool definitions, `tool_use` blocks (Claude's calls) and `tool_result` blocks (returned outputs) does not give the full token overhead of tools on the Claude API. A further amount, set by the model and by `tool_choice`, joins the regular input and output tokens in the request's total cost. It comes from text that the API inserts by itself whenever `tools` is used, so that the model can call tools: the tool use system prompt.